Do the design jobs reach out to the internet while they run? A network engineer wants a clear answer before opening any outbound routes for a new workload. In the Binder Gauntlet cluster setup from Anthropic's anthropics/life-sciences repository, no step makes an outbound call. The model weights are baked into the container image at build time, and the inputs sit on the work volume mounted at `/work`, so a job has nothing to download. On its own, that is a property of the tools. The guide describes how to make it stronger: where the cluster's network plugin enforces NetworkPolicy, a default-deny egress policy on the namespace turns the absence of outbound calls into a guarantee. The condition matters, because the guarantee depends on a plugin that enforces the policy.